Keeping a math item on grade means using numbers and representations inside the grade's range and inside any constraints carried by the part of the standard the teacher confirmed as the focus. It also means the rigor label agrees with the standard and the rigor table determines the item's format. Claude is held to these conditions by the cross-cutting checklist of k12-check-for-understanding, the formative-check skill in Anthropic's k12-teacher-skills repository.